**Narrowing or splitting a project report**

Charting November 2026's spend day by day takes one added parameter in the Python SDK:

```python
import anthropic

client = anthropic.Anthropic()

rows = client.beta.organization.analytics.cost.list(
    starting_at="2026-11-01T00:00:00Z",
    ending_at="2026-12-01T00:00:00Z",
    group_by=["claude_project_id", "tags.claude_project[cost_code]"],
    time_bucket_width="1d",
    limit=1000,
)
```

That parameter is `time_bucket_width`. When a manager wants only one claude.ai project or one code instead, add a project or project tag filter. Each variant of this Usage and Cost Analytics API request (beta, Claude Enterprise with access to project tags) covers at most 31 days; shorter buckets and other dimensions fall under their own limits.